Where does the number ten go? A developer on a university library's Java system wants to fetch the library's Anthropic organization members in batches of ten. The Python snippet a colleague sent passes `limit=10` directly, and she has no idea what object Java expects in its place or which package to import.

For the Admin API, the Claude Platform interface that manages an organization, the Java SDK constructs parameters with builders. They come from `com.anthropic.models.beta.organization.*`. The builder for the member list is `UserListParams`:

```java
var params = UserListParams.builder().limit(10).build();
client.beta().organization().users().list(params);
```

She starts with `.builder()`, sets `limit(10)`, finishes with `.build()`, and hands the result to `list(params)`. Adding `.autoPager()` to that call pages through all members automatically. The Admin API accessors appear in SDK releases from August 26, 2026 on.